Suppose a publish entry in the Compliance API activity feed concerns a Claude artifact whose `claude_published_artifact_id` has no `cart_` prefix, so it is not a Code Artifact, and its title is needed. The deprecated `title` field of `claude_artifact_published` is no longer populated, so the route runs through `claude_artifact_version_id`. A publish not linked to an artifact version has no such id, and a deleted artifact cannot be looked up. Otherwise, the id can be looked up with Get artifact metadata.